# Review: a draft `sshHostCommands` entry for a mixed fleet

An administrator drafted one Claude Desktop `sshHostCommands` entry, the setting that lets users create a remote machine for Claude Code SSH sessions. The plan was to send it to Windows, macOS, and Linux computers through server-managed settings. `acme-dev` stands for the company's tool.

```json
{
  "sshHostCommands": [
    {
      "id": "devbox",
      "name": "Dev box",
      "command": "acme-dev create \"$TEAM\" | tail -n 1"
    }
  ]
}
```

**Wrong delivery channel.** Desktop ignores `sshHostCommands` in server-managed settings. Set the key in Claude Code's mobile device management (MDM) policy or in the managed settings file on each computer.

**One entry can't serve every platform.** Deploy one to Windows computers and another to macOS and Linux computers. A bare name such as `acme-dev` works only on macOS and Linux, where it must be on the `PATH` exported by the user's login shell. Windows needs the absolute path, from the drive letter, of an `.exe`, `.cmd`, or `.bat` file, with backslashes doubled in JSON or written as `/`. For a team deployment, use the full path on all platforms.

**Shell syntax is inline.** The pipe, the variable, and the quoted argument have to move into a file. For macOS and Linux, write an executable script with a `#!` line and point `command` at its absolute path. For Windows, use a `.cmd` or `.bat` file, which Desktop runs through `cmd.exe`.

**Quotes are in the wrong place.** They work only around the program's path, and either kind requires Claude Desktop v4.16336.0 or later. A path with a space takes single quotes, as in the corrected Windows value:

```json
"command": "'C:/Program Files/Acme/create-devbox.cmd'"
```